Design systems made in the standalone version of Claude Design, which closed on December 14, 2026, can be moved into Claude on paid plans. The move is done from the Artifacts page in Claude, and afterward Claude can use them in any chat, including in Claude Code. With the HIPAA-ready configuration, they move only when an Owner or Primary Owner uses "Move everything." The Free plan doesn't include design systems in Claude, but Free users can download the ones they own.